# Meeting minutes: garden-center assistant pilot, June 26, 2025

These fictional minutes cover a pilot of Claude Platform for a plant-care chat assistant.

**1. How the pilot is wired.** The existing chatbot was written for OpenAI. It now reaches Claude through the OpenAI-compatible API endpoint that Anthropic launched on February 27, 2025. The engineer reported editing three things: the model name, the base URL, and the API key. She reminded the group that this layer was offered for testing Claude models and covered core chat completions functionality.

**2. Leaf photos.** Customers want to send pictures of sick plants. The group discussed Claude Haiku 3.5, which gained vision support on February 24, 2025 and could analyze images from then on.

**3. Frost warnings and pest alerts.** Such questions depend on fresh information. The web search tool, launched in the Claude API on May 7, 2025, gave Claude access to up-to-date information from the web. It was added to the list of features to evaluate.

**4. Saturday's errors.** Several requests failed with 429 rate limit errors. The engineer located the spike on the Claude Console Usage page, which had shown 429 error rates, along with hour-level and minute-level granularity, since May 22, 2025.

**5. Spending report.** The project lead asked who could read the pilot's costs. The engineer holds the Developer role, which had been limited to the Usage page and shut out of the Cost page until June 23, 2025. Access to the Cost page opened to that role three days ago, so she will compile the figures herself.